**Q: How do I tell whether compiling policy into rules is worth it for us, rather than overkill?**

The Claude Cookbook pattern from "Content policy enforcement with Claude", where Claude compiles policy prose into deterministic JSON rules and a model-free engine issues verdicts, is a good fit under four conditions. The policy is your own and changes often. Verdicts have to be explained to submitters or auditors. The same content gets re-checked across placements or policy versions. And the people who own the policy aren't engineers. It fits poorly for single-category detection with an industry-standard taxonomy, where dedicated classifiers are right, and for one-off classification, where a plain prompt is simpler.